**Q: Code review flagged my PR, which replaces an outside API key in our `limited` sandbox with one minted by the org running the session. Why is that a problem?**

Your reviewer is right. In Claude Managed Agents (beta), the agent's tool settings, approvals and budget do not apply to Claude API calls that sandbox code makes with an API key or access token from the session's organization. The swap leaves a call that none of those controls govern, so never replace another organization's key this way. Move the call out of the sandbox.

Trusting the outside organization has the same gap: the agent's tool settings, approvals and budget don't apply to calls made with a trusted organization's credentials either. Those calls also follow that organization's data retention, encryption and region settings.